An investor relations manager is asked by a pension fund how much of a deal's gain came from higher earnings, from a richer sale price and from repaying loans. The fund invested $200 million, EBITDA rose from $50 million to $70 million, the multiple went from 8x to 9x, and $60 million of debt was repaid.

The returns-analysis skill in Anthropic's anthropics/financial-services repository gives three attribution formulas:

```
Growth: (Exit EBITDA - Entry EBITDA) × Exit Multiple / Equity
Multiple: (Exit Multiple - Entry Multiple) × Entry EBITDA / Equity
Leverage: Debt paydown over hold period / Equity
```

On her figures, growth is 20 × 9 / 200 = 0.90, multiple is 1 × 50 / 200 = 0.25, and leverage is 60 / 200 = 0.30. The growth formula uses the exit multiple, while the multiple formula uses entry EBITDA.